A freelance consultant is attaching a Bundle to a client's design channel and has two candidate identifiers in front of her, one of them copied from Slack. Which belongs in the configuration? For the Anthropic Terraform provider's `anthropic_beta_claude_tag_bundle_target` resource, the optional string argument `slack_channel_id` names the Slack channel to attach the Bundle to. It expects the channel object's `id`, which starts with `slch_`. Slack's own `channel_id` is a different value and is not the one to use, so the prefix is the thing to check.

```terraform
slack_channel_id = "slch_01SvpyRQK3nN6eH9uhRA7n1q"
```

Getting it right the first time matters, since `slack_channel_id` cannot be updated in place. Correcting it afterwards makes Terraform destroy the resource and re-create it.